**A teammate flipped one of our services back to `budget_tokens` and it ran without errors. I thought that parameter was gone. Why did it work? The model is Claude Sonnet 4.6.**

Claude Sonnet 4.6 still accepts `thinking.type` set to `"enabled"`, and so does Claude Opus 4.6. That value turns on extended thinking, where `budget_tokens` fixes the thinking budget. Because the Claude API keeps honoring it on these two models, you can leave adaptive thinking and restore a budget there.

Working isn't the same as current, though: extended thinking is deprecated on both models. The service will break if you upgrade it unchanged to Claude 4.7 or later, since those models return a 400 error for `"enabled"`. Any further rollback on the 4.6 models should happen between turns, and the request after it misses the prompt cache.